Per-model `system` prompts and `tools` lists can break preserved thinking on the Claude API even when each one is fixed and never re-rendered. The break occurs when one model prefix-checks another model's thinking blocks, meaning it verifies that the conversation before each block is unchanged. A different prompt or tool set on the second model then counts as a change. Where one model checks another's blocks, the fix is to send both models the same `system` and `tools`.